The tldraw plugin, as its Claude marketplace listing describes it, produces drawings on request. A user asks Claude for a diagram and it appears. Four kinds are named as things to ask for: a flowchart, an architecture diagram, a wireframe, and a mind map. The listing's own wording is "Ask for a flowchart, architecture diagram, wireframe, or mind map and it appears."